**Code review: cleaning up an older Claude Messages API client**

*Comment 1, message ordering helper.* This helper inserts placeholder messages so that roles strictly alternate, and adds a dummy `user` message at the front of the list. Neither step is needed to avoid an ordering error. From October 8, 2024 onward, the Messages API combines back-to-back `user` messages, or back-to-back `assistant` messages, into one message. It also accepts input whose first message is not a `user` message. A role sequence like this one no longer errors:

```
user, user, assistant
```

The two `user` messages are treated as a single message.

*Comment 2, beta headers.* The client still attaches beta headers for prompt caching, PDF support and token counting. These left the beta-header requirement on December 17, 2024, together with the Models API and the Message Batches API. Please remove them.

*Comment 3, hard-coded model list.* The allowlist includes Claude Instant, which was retired along with Claude 1 on November 6, 2024. It also names Claude 2.1, whose deprecation was announced on January 21, 2025 alongside Claude 2 and Claude Sonnet 3. I suggest replacing the static list with the Models API, which can query available models, validate a model ID and turn an alias into its canonical ID.

*Comment 4, tool handler.* The handler reads only the first tool call. If one call is all this code supports, put `disable_parallel_tool_use: true` in `tool_choice` so that Claude uses no more than one tool.